An MCP tool that has to summarize, classify or generate text does not need a model client of its own. The advice in the server-capabilities reference of the `build-mcp-server` skill (from the `mcp-server-dev` plugin) is to hand that inference to the host. One condition applies: the client must support it, which the server confirms beforehand by looking at `clientCapabilities.sampling`. Without that support, the server falls back to bringing its own LLM. This delegation of LLM calls is called sampling.